**Where do I change a setting when the session isn't on my machine?**

Sofia, a QA engineer, runs nightly-failure investigations as Claude Code cloud sessions. She keeps editing `~/.claude/settings.json` on her workstation and starting new sessions, but their behavior never changes, because a cloud environment doesn't read her copy of that file.

Claude Code gives her two working routes:

1. **Set an environment variable on the cloud environment**, the place where the cloud session runs.
2. **Commit the key to the repository's `.claude/settings.json`**, the shared project settings file. This works only in a session that reads the file, meaning one that started with a single repository and had none added later.

The second route has limits. Cloud threads in a project apply none of that file's permission rules, hooks, or `env`, and multi-repository sessions in an Anthropic-hosted environment read only `enabledPlugins` and `extraKnownMarketplaces`. For those sessions, Sofia uses the environment variable.